**Get project document content (Claude API, Compliance API)**

"Get project document content" is an endpoint in the Compliance API part of the Claude API. It is called with the GET method on the path below, and it returns detailed information about one specific project document. That information includes the text content of the document itself, so the response carries more than a name or an identifier.

```
GET /v1/compliance/apps/projects/documents/{document_id}
```